`satisfied`, `failed` and `max_iterations_reached` all lead a Claude Managed Agents (beta) session to `idle` when they appear as the `result` of a `span.outcome_evaluation_end` event, which closes a cycle of grading against a rubric. With `max_iterations_reached`, one final acknowledgment turn comes first, and no further evaluation runs. A fourth value, `needs_revision`, behaves differently: the agent begins a new iteration cycle instead of the session going idle.